Capping spending, managing seats on a self-serve basis and seeing how the Claude Code coding agent is used are tasks that admins can do on either of Claude's two business plans. Anthropic stated on August 20, 2025 that granular spend caps, self-serve seat management and Claude Code usage analytics are included in the Team plan as well as the Enterprise plan.